**Q: In Anthropic's advisor strategy, I assume Opus takes over when the smaller model gets stuck, running the tools and writing the answer itself. Is that right?**

No. In the advisor strategy that Anthropic described on April 9, 2026, the advisor never calls tools and never produces user-facing output. Its only job is to give guidance to the executor.

The executor, which is Sonnet or Haiku, runs the task end-to-end: it calls tools, reads the results and iterates toward a solution. On reaching a decision it can't reasonably solve, it consults Opus as the advisor. Opus accesses the shared context and returns one of three things: a plan, a correction or a stop signal. The executor then resumes the work. Anthropic's published evaluations of this arrangement used Sonnet 4.6 or Haiku 4.5 as executor and Opus 4.6 as advisor.